**I've built MCP servers before. What's the minimum my server must do to work as a Claude Code channel?**

Three things are required of a channel, which is an MCP server that pushes events into a Claude Code session:

1. Declare the `claude/channel` capability. That declaration makes Claude Code register a notification listener for the server.
2. Emit `notifications/claude/channel` events whenever something happens that Claude should hear about.
3. Connect over the stdio transport, since Claude Code spawns the server as a subprocess.

The stdio step is standard MCP work, so the capability and the notification method are the channel-specific parts. Channels are in research preview. Team and Enterprise organizations must explicitly enable them, and custom channels are tested locally with `--dangerously-load-development-channels`.